**The `s`, `e`, and `c` keys in the MCP Inspector TUI**

Three keys in the MCP Inspector's terminal interface (the TUI) depend on focus. `s` normally opens the Tasks tab but clears OAuth state while the Auth pane is focused. `e` normally opens Events but edits roots while the Info pane is focused. Neither switches tabs in those panes. `c` connects only a disconnected server, and it refreshes the Server Card while the Info pane of a connected server is focused, so its two uses never collide.